**Where the Resumable Messages beta runs**

Resumable Messages, which continues a paused Claude turn with a resumption token, has beta status on the Claude API, Claude Platform on AWS, Microsoft Foundry, Amazon Bedrock, and both forms of Claude Models on Google Cloud (Anthropic managed and Google managed). Amazon Bedrock has restrictions. The feature is not available in AWS GovCloud, and on Amazon Bedrock (bedrock-runtime) it works through InvokeModel only, not through Converse.